Tomás maintains a mobile app and has written down only how to build it in the notes he keeps for Claude. He asks how much that covers. The Commands/Workflows criterion in the claude-md-improver skill's CLAUDE.md rubric answers him. Full marks, 20 points, require all essential commands documented with context: build, test, lint and deploy commands are present, the development workflow is clear, and common operations are written down. Most commands with some missing context earn 15. Basic commands with no workflow earn 10, a few commands with many missing earn 5, and no documented commands earn 0. To climb the scale, Tomás adds his test, lint and deploy commands and describes how a change moves through development. The skill is part of the CLAUDE.md Management plugin.